# Ask the platform engineer: "I interrupted on Friday. What will I find on Monday?"

**The letter.** My Claude Managed Agents (beta) session had two dynamic workflow runs open, each sorting product reviews across many threads. Spending was near the session's budget, so I sent `user.interrupt` and went home. Is the work frozen until I return?

**The reply.** You cannot count on that. The interrupt stopped your agent's turn, but both runs stayed open, since no event from a client ends a run. Either one might have paused or carried on, and the events might not tell you which. A pause is no safe harbor either: a paused run's lifetime might keep elapsing, so you may come back to `timeout_error`.

On Monday, look first for `workflow_run.status_ended`. It is sent even for runs that end after an interrupt. What might be missing is the agent's own turn on the notice that a run ended, so silence from the agent proves nothing. Read `result` yourself, or prompt the agent with a `user.message`.

For a run that is still open, send a `user.message` asking the agent to continue its runs, which might be waiting for exactly that. If you would rather drop the work, ask it to stop them, and each stopped run ends with `result.type: "stopped"`.

Check the budget before either request. While the session is `idle` with `budget_reached`, a `user.message` returns 400, whether it says stop or continue, until you raise or remove the budget. Had you wanted the work ended on Friday, the step to take was a message asking the agent to stop its runs.